**Q: How many rows for the "We Are / We Are Not" table?**

At least 4, and ideally 5 to 7. That is the range set by the usage notes of the guideline template in Tribe AI's Brand Voice plugin for Claude Cowork. The template calls this table the "foundational brand identity anchor." Each row pairs a voice attribute and its brief description with a counter-attribute and what to avoid:

```markdown
| We Are | We Are Not |
|---|---|
| **[Attribute 1]** — [brief description] | **[Counter 1]** — [what to avoid] |
```

A table with three rows falls short of the minimum, while four rows meets it but sits below the ideal range.